**`workspace_role` in List Service Account Workspace Members**

`workspace_role` is a field on every entry that the Claude API returns from List Service Account Workspace Members, `GET /v1/organizations/workspaces/{workspace_id}/service_accounts`. It gives the role of that service account in the workspace being listed. One example value is `workspace_admin`, which appears in an entry like this:

```json
"workspace_role": "workspace_admin"
```

The endpoint needs an `org:admin` OAuth access token and refuses Admin API keys.